**How to control model, effort and subagents in Claude Code 2.1.257**

1. **Know the default.** Version 2.1.257 made Claude Fable 5.1 (`claude-fable-5-1`) the default Fable model. It has 1M context and is priced at $10/$50 per Mtok (million tokens), and its cache reads cost $0.25/Mtok.

2. **Check the model in VS Code.** The extension's input footer gained a model pill that displays the current model. It opens the model picker, which has an Effort row and a "More models" page.

3. **Change effort for one session.** Open `/effort` and use `s` to apply the change to the current session only, the same way `s` works in `/model`. A new model can carry a default-effort hold. The `--effort` flag now lifts that hold only for the session it was passed to, where it used to lift it permanently. For a Remote Control session, an effort picked on claude.ai applies during the hold.

4. **Put every subagent on one model.** Subagents can get a model override when they are spawned or from their agent definition. Set `CLAUDE_CODE_SUBAGENT_MODEL_FORCE` to have both kinds ignored. Every subagent then uses `CLAUDE_CODE_SUBAGENT_MODEL`, or the main model.

5. **Branch off without losing the cache.** Running `/fork` starts a new background session from the conversation. Since 2.1.257 that session keeps the original conversation's prompt cache, because its worktree briefing arrives as a message and the system prompt is not changed for it.